**The supplier-bid contract: missing-data rules**

The supplier-bid contract is the file `plugins/claude-for-manufacturing/shared/contracts/supplier-bid.md` in Anthropic's claude-plugins-official repository. It defines two records, the supplier bid and the buyer's selection record, and it states how missing data is handled by two consumers. The first is the bid comparison, which is step 12 of the `supplier-quote-request` skill. The second is the outside-processing line that the `quote-build` skill prices during its cost buildup. Each consumer has its own table of situations and required behavior.